**Q: When a network quality update arrives in the Zoom Meeting SDK for Windows, how do I know if it's about sound, camera or a shared screen?**

Read the `MeetingComponentType` argument of the `onUserNetworkStatusChanged` callback, which reports quality updates for all users. The Zoom plugin for Claude, in Anthropic's `knowledge-work-plugins` repository, lists four values for this enum in its service quality example:

```cpp
enum MeetingComponentType {
    MeetingComponentType_Def = 0,   // Default/unknown
    MeetingComponentType_AUDIO,     // Audio component
    MeetingComponentType_VIDEO,     // Video component
    MeetingComponentType_SHARE,     // Screen share component
};
```

The example handles the value with a `switch` statement. It maps `MeetingComponentType_AUDIO` to "Audio", `MeetingComponentType_VIDEO` to "Video" and `MeetingComponentType_SHARE` to "Share", and its `default` case uses "Unknown".